On a four-person team building an invoicing app, an engineer renames a setting, and the help page still shows the old name weeks later. Nobody on the team owns the docs, and the engineering manager wants changes caught without depending on someone's memory.

Mintlify, a documentation platform on the Claude Marketplace, offers automatic docs updates for this case. Its listing describes an always-on agent, powered by Claude, that works in three steps. The agent connects to the customer's code and the context around it. When something changes, it drafts updates to the docs. It then opens a pull request, which is a proposed change submitted for review. For this team, the manager would get a draft in a pull request to read, and would not have to notice the outdated page first and start the rewrite from nothing.